**Claude tries my MCP tool, but nothing comes back**

Sometimes Claude for Desktop reaches for a tool on your MCP (Model Context Protocol) server and the attempt fails with no clear explanation. Start with the app's MCP log files, such as `mcp.log` and `mcp-server-SERVERNAME.log`, and look for errors there. Next, confirm that the server itself compiles or builds cleanly and starts without problems. A full restart of Claude for Desktop is the third thing to try. These are the standard steps for tool calls that fail silently.